# Glossary: five terms behind Claude task budgets

**Task budget.** A number of tokens that a developer gives Claude for a whole agentic loop, counting thinking, tool calls, tool results and output. Claude receives a running countdown and paces its work against it. The feature is in beta on the Claude API, Claude Platform on AWS, Claude Models on Google Cloud and Microsoft Foundry, and each of those platforms supports it on select models only.

**`output_config.task_budget`.** The field of a Messages API request that carries the budget, for example `{"type": "tokens", "total": 64000}`. The request also has to include the feature's beta header.

**Beta header.** A value sent with a request that opens access to experimental features and new model capabilities before they become part of the standard API. Task budgets require `task-budgets-2026-03-13`, which the Python SDK accepts as `betas=["task-budgets-2026-03-13"]`.

**Advisory.** The word describes how much force a task budget has. The budget informs the model, and the API does not stop Claude when the count runs out. Claude might go over the budget when interrupting an action would be more disruptive than completing it. The limit that the API enforces is `max_tokens`, which applies to each individual request and cuts the response off with `stop_reason: "max_tokens"`.

**Session budget.** The way to cap spend in Claude Managed Agents. Task budgets belong to the Messages API and are not available in Managed Agents, so a developer building there sets a session budget instead. A Managed Agents budget amount is written in cents, so "500" means $5.